Three new hires at an insurance firm try to install Claude Code from the office network, and each sends the network administrator a different certificate complaint. He sorts them by message.

The first reports `TLS connect error`; on another machine the same class of problem reads `SSL/TLS secure channel`. Both are fixed by updating the CA certificates, the certificate authority certificates that a computer trusts when it verifies a secure connection.

The second sees `unable to get local issuer certificate`. For Claude Code, this one is fixed by configuring the corporate CA certificates.

The third pastes `CRYPT_E_NO_REVOCATION_CHECK`, whose sibling is `CRYPT_E_REVOCATION_OFFLINE`. A revocation check asks whether a certificate has been withdrawn. These two codes require working around blocked revocation checks, so the administrator treats that ticket separately from the other two.